# Forum Thread: "My Stream Says a Different Model from the Very First Event"

**Original post.** I stream from `claude-sonnet-5-6` with `fallbacks` set. Sometimes the first event arrives late and `message_start` names a model that I didn't request. Is something broken?

**Reply 1.** That is server-side fallback, which retries a refused request on another model. If your model refuses before writing anything, the API holds the first event until the fallback attempt begins. So `message_start` carries the fallback model's name, and a `fallback` block, the handover marker, comes ahead of the answer.

**Original poster.** The next turn also came from that model, but with no `fallback` block.

**Reply 2.** Look at `usage.iterations`. A turn without `fallback` blocks is one of two things. With no `fallback_message` entry, your requested model answered. With `fallback_message` and no entry for your model, sticky routing served it: once a fallback model has answered, later requests in that conversation that set `fallbacks` go directly to it. The top-level `model` names whichever one produced the message.

**Original poster.** And when the refusal comes after some output, does the new model see all of it?

**Reply 3.** Only the `text` blocks, and it continues from those. The first model's other blocks stay in `content`, but the fallback model doesn't read them. Enabling Resumable Messages changes the rules for which blocks stay.

**Original poster.** Will this work for our Google Cloud deployment?

**Reply 4.** It is in beta on Claude Models on Google Cloud (Anthropic managed) as well as on the Claude API, with the header `server-side-fallback-2026-07-01`. Besides claude-sonnet-5-6, it supports claude-sonnet-5-5, claude-mythos-5-1, claude-mythos-5-2, claude-fable-5, claude-fable-5-1, claude-fable-5-2, claude-opus-5, claude-opus-5-5 and claude-opus-5-6.